**Q: If a patient's chart generally suggests that a policy criterion is satisfied, Claude can mark it MET in the prior auth assessment, right?**

A general impression is not enough. The Intake & Assessment subskill of the Prior Authorization Review skill (anthropics/healthcare repository) tells Claude not to mark a coverage policy criterion as "MET" without specific evidence. It also asks Claude to document the exact clinical facts that support each criterion. The assessment file, `waypoints/assessment.json`, has an evidence field in every criterion entry, and MET is only one of three statuses:

```json
{"criterion": "...", "status": "MET/NOT_MET/INSUFFICIENT", "evidence": [...], "notes": "...", "confidence": 0-100}
```

Clear, specific evidence is expected for each criterion evaluated.